`sources` is a field in the response of the Claude Tag Get Slack Channel endpoint (GET `/v1/organizations/claude_tag/slack_channels/{id}`, beta Claude API). It names the settings level that each value comes from, whether or not the request uses `include_inherited=true`. A caller therefore distinguishes the channel's own value from an inherited one by looking at its source, and not by checking whether the value is null.